**Anthropic.Bedrock 1.0.0: API version 2026-10-21**

Version 1.0.0 of the Anthropic C# SDK's Anthropic.Bedrock package was released on 2026-10-21. It added support for the new API version 2026-10-21, whose name matches the release date. The same item was listed both as a feature and as a breaking change. Version 1.0.0 followed 0.14.0 (2026-10-14) and moved the package past its 0.x numbering.